**Any real example of shop-floor technicians using Claude with photos?**

Lina Ochman, Anthropic's Head of U.S. SMB, gives one in "What 1,000 small business owners taught us about AI," her September 10, 2026 article on the Claude SMB Tour workshops. At an industrial systems integrator outside Dallas, field technicians take a photograph of an unlabeled part on the shop floor, and Claude identifies it in seconds. Ochman says identifying such parts was formerly a manual process that used to take hours. The example supports her first lesson from the tour, that AI levels the playing field for non-technical entrepreneurs and their employees.